**Is there a dedicated refusal event I can subscribe to in the Managed Agents stream?**

Refusals are read from an event that you already handle. In Claude Managed Agents (beta), inspect `session.status_idle` and treat the turn as refused if either `stop_details` or `stop_reason` has the type `refusal`. In Python, inside the event loop:

```python
if event.type == "session.status_idle":
    refused = any(
        field and field.type == "refusal"
        for field in (event.stop_details, event.stop_reason)
    )
```

Java and PHP name the fields `stopDetails` and `stopReason`, while C# and Go use `StopDetails` and `StopReason`. This check has a limit: a refusal that gives no details can look like an ordinary end of turn. Add the handling before you move the agent to a new model.